**Immutability rules in the anthropic-sdk-ruby CLAUDE.md**

The CLAUDE.md of the anthropic-sdk-ruby repository says that immutable things should actually be immutable, and it lists four practices. Constants and lookup tables are frozen. Anything handed to user code is deep-frozen with `Util.deep_frozen_copy`, which is what the middleware path does for `APIRequest`. Arrays and hashes supplied by a caller are copied with `dup` before being stored. Finally, the SDK should not hand out references through which callers could mutate state that is presented as fixed.